Agents in a Claude Managed Agents (beta) multiagent session share one filesystem, and a specialist that only inspects files can be limited to reading tools. The recipe starts from nothing and adds back three tools: `read`, `glob` and `grep`. In configuration terms, `agent_toolset_20260401` is disabled in `default_config` and those three names are enabled in `configs`. This Python SDK call builds a read-only concurrency reviewer that way:

```python
reviewer = client.beta.agents.create(
    name="Concurrency reviewer",
    description="Read-only reviewer for race conditions and deadlocks.",
    model="claude-sonnet-5-6",
    system="Review only the files you are pointed at.",
    tools=[{"type": "agent_toolset_20260401",
            "default_config": {"enabled": False, "permission_policy": {"type": "auto"}},
            "configs": [{"name": n, "enabled": True} for n in ("read", "glob", "grep")]}],
)
```